Why did a session capped at $5 (an amount of `"500"` cents) end above $5? Claude Managed Agents lets the model request that crosses the cap finish, so each running thread can overshoot by up to one model request. If async tools are in use, scripts and calls that were open at the cap can keep going and raise the cost further. A session budget limits new work rather than halting at an exact figure, because the platform compares consumed list-price cost with the cap before each model request. That mechanism is a pre-request gate.